Claude Models on Google Cloud (Anthropic managed) supports only part of the legacy Usage and Cost API. The usage endpoint, `/v1/organizations/usage_report/messages`, is available, while the cost endpoint, `/v1/organizations/cost_report`, is not. Cost data on this platform comes from two other places: the Usage and Cost Analytics API (beta) or the Cost page in the Claude Console.